# Note for Owners: what you can and can't enable for Claude Code Remote Control

Remote Control allows members to continue a Claude Code session on their own machine from claude.ai/code or the Claude mobile app. For Team and Enterprise organizations it begins switched off, and members who try it get "Remote Control is disabled by your organization's policy". What an Owner can do depends on how the organization is configured.

**Standard configuration.** Open claude.ai/admin-settings/claude-code and turn on the **Remote Control** toggle. The setting is held on the server for the organization.

**HIPAA configuration.** Remote Control defaults to off here as well, but an Owner is able to turn it on after the unified HIPAA configuration has been applied. Members then restart Claude Code. Two signs identify this case from a member's report: the error lacks any instruction to contact the organization admin, and `/status` lists `HIPAA` on its `Organization configuration` line. Members on releases earlier than v2.1.267 saw different text, "Remote Control isn't available for your organization due to its compliance policy".

**Zero Data Retention.** A Zero Data Retention banner on the Claude Code admin settings page means that Remote Control isn't offered to your organization. An Owner has no way to switch it on.

| Configuration | Default | Owner can enable it? |
|---|---|---|
| Team or Enterprise | Off | Yes, with the toggle |
| HIPAA configuration applied | Off | Yes, once the unified HIPAA configuration is applied |
| Zero Data Retention banner shown | Unavailable | No |